`merchant-agent/core` is a directory in Anthropic's GitHub repository anthropics/commerce-agents, and it contains the Python package `merchant_agent`. The merchant agent is a Claude-based agent that a business's staff use to run the back office, and it runs on three paths: the Messages API, the Claude Agent SDK and Managed Agents. This package holds everything those three paths agree on. The turn loops are kept elsewhere, in the sibling directories `runtime-messages-api/` and `runtime-agent-sdk/`, and the server for the hosted path is in the sibling directory `managed-agents/`.